Rafael runs a print shop. A customer has shared two items with him in Google Drive: a logo image and a brochure text written in Google Docs. He needs the actual bytes of the image and a PDF of the brochure.

The two items take different calls in the Google Drive API v3, as the google-drive-api skill's reference in anthropics/claude-tag-plugins lays out. `GET /files/{fileId}` returns file metadata and accepts `fields`, `supportsAllDrives` and `acknowledgeAbuse`. Adding `?alt=media` makes it download the binary content, which suits the logo. A Google Workspace file such as the brochure is converted to another format with the export call, where `mimeType` is required:

```
GET /files/{fileId}?alt=media
GET /files/{fileId}/export?mimeType=application/pdf
```

Export has a maximum of 10 MB, a limit Rafael should keep in mind for a long brochure.